Which records matter? An engineer at a marketplace for used farm machinery has many kinds of Claude organization events in the company's log platform and wants one saved view for everything about security sign-offs.

One activity type in the Compliance API Activity Feed covers Anthropic's five sample attestation rules for Security posture, where an attestation is a statement recorded about a security control:

```sql
type == "org_security_control_attestation_updated"
```

Each rule narrows that type further in the security information and event management (SIEM) system:

* **Risk accepted:** `status == "accepted_risk"`, excluding `system_actor`.
* **Control attested as Failed:** `status == "control_failed"`, excluding `system_actor`.
* **Editor outside an allowlist:** any actor other than a listed `user_actor` or a `system_actor`.
* **Burst of changes:** many distinct `id` values from one `actor.user_id` in a short window.
* **Ended automatically:** `action == "lapsed"`.

The Compliance API must be enabled and its activities stored in the SIEM.